Candidates who had been screened by AI passed human interviews at 5x higher rates, and recruitment cost 85% less than traditional methods, in a technical hiring example from Anthropic's November 2025 article "Building AI agents for startups." The volume behind those results was 3,000+ interviews a day, run with Claude. Anthropic credited them to Micro1, a talent sourcing platform.